**The build-zoom-phone-integration skill**

Anthropic's knowledge-work-plugins repository on GitHub carries a partner-built Zoom plugin for Claude, and one of the skills inside it covers Zoom Phone. Its name is build-zoom-phone-integration, headed `/build-zoom-phone-integration`. It is a reference skill, intended for use after a request has already been routed to a phone workflow. From that point it supports work on OAuth, Phone APIs, webhooks, Smart Embed events, URI schemes, CRM or CTI dialers, and call handling automation.

The skill declares trigger phrases that mark a request as Zoom Phone work. They include "zoom phone", "phone smart embed", "zoom phone api", "zoom phone webhook", "call history", "call handling", "zoomphonecall", "zoomphonesms", "phone crm integration" and "call element".

Several of those phrases correspond to the three integration surfaces that the skill recognizes:

- **Smart Embed**, which works through an iframe plus postMessage.
- **REST plus webhooks**.
- **URI launch**, using `callto`, `tel`, `zoomphonecall` or `zoomphonesms`.

Some topics are handed to sibling skills in the same plugin, a practice the skill calls chaining. OAuth setup and the token lifecycle go to the oauth skill. Phone and account resources reached over REST belong to rest-api. Event delivery and signature validation are covered by webhooks. When a user mixes Zoom Phone with Contact Center, the phone skill chains with contact-center for the blended journey.